**How Claude answers "What time is it?"**

To answer the question "What time is it?", Claude needs a piece of information from outside the conversation: the current time. In a Python application that uses Claude with Google Cloud's Vertex AI, Claude gets it by calling a date/time tool that the developer has written. That tool is ordinary Python code, run at the moment Claude determines that extra information is required to finish the task. The name for such code is a tool function.